Suppose an application needs JSON from Claude and already has a schema that the JSON must follow. Listing the keys in a prompt is possible, but Anthropic points this case to a dedicated Claude API feature instead of prompt wording or a prefilled `Assistant` turn. That feature is structured outputs, available on the models that support it. Prompting techniques stay the choice only where a schema is too restrictive for the output.